**Q: My coworker and I both use Claude Desktop through Claude for Government, and her model list isn't the same as mine. I assumed everybody at one agency gets identical models. Is my install broken?**

Probably not, because the list isn't agency-wide. The model picker in Claude Desktop on Claude for Government shows the models that go with your seat tier, which your organization assigns to you. Two people on different seat tiers can see different lists, and that is expected.

Compare seat tiers first. If she turns out to be on the same tier as you and still has a model you lack, the app version may be the cause, since some models require a newer Claude Desktop. Update the app, or ask your IT administrator to do it.